Accepted and expired invites appear next to pending ones when an organization's invites are listed through the Claude API without a status filter. Code that treats every returned invite as still pending would be wrong in that case, because all three statuses are included. The mix results from omitting the `statuses[]` query parameter on `GET /v1/organizations/invites` (List Invites), and supplying that parameter narrows the list to the chosen statuses.